**Q: After I kick off a Managed Agents session, am I stuck waiting until it's done? I'd like to watch it and change course if it wanders.**

You can step in while it runs. The session event stream in Claude Managed Agents (beta) lets you send events, stream responses, and interrupt or redirect the session mid-run.

Take a session working on an outcome, meaning a defined end result that a grader checks against a rubric. On the stream, `agent.*` events such as messages and tool use show its progress. Sending a `user.message` event directs the agent's work as it goes, though that is optional. A `user.interrupt` event pauses work on the current outcome and marks the `result` of the `span.outcome_evaluation_end` event as `interrupted`, after which you can start a new outcome.